**Members declared by `browser_toolset_20260801`**

`browser_toolset_20260801` is the `tools` entry type for the Claude API's browser use tool, and it declares 31 member tools. Four of them are disabled by default and appear only when the developer enables them: `javascript_exec`, `file_upload`, `read_console` and `read_network`. That leaves 27 members available by default. As a security precaution, `javascript_exec` and `file_upload` should remain disabled unless the application needs them.